Looking up a Claude Tag Slack channel by Slack's identifiers in Terraform starts with the workspace. The value needed is the one Slack assigns, which begins with `T` and appears on a channel object as `slack.workspace_id`; the `id` of the workspace object is the wrong value here. In Anthropic's public beta provider, it goes in `slack_workspace_id`, the one required member of `find_one_by` on `anthropic_beta_claude_tag_slack_channel`.

```hcl
find_one_by = {
  slack_workspace_id = "T0123ABCD"
}
```